**Decision guide: does the 42Crunch API Security Testing plugin fit a project?**

Four questions help a team compare its needs with what the Claude marketplace listing for 42Crunch API Security Testing describes.

**1. Does the team develop with Claude Code?** Claude Code is where this plugin runs its API security automation. The plugin was designed for AI-assisted development workflows, so a team already building APIs that way matches its intended setting.

**2. Are there OpenAPI specs to check?** Automatic auditing of OpenAPI specs is the first capability in the listing's description, which makes the plugin relevant to projects that have such specs.

**3. Which vulnerabilities matter, and should fixes be included?** Detection is aligned with OWASP API Security risks, the listing says, and it cites BOLA and BFLA as included. Finding problems is only part of the described job, because the plugin also applies AI-powered fixes.

**4. When should problems surface?** The plugin's purpose is to catch API security issues while development is under way. It supplies continuous guardrails by cycling through four stages in order: audit, scan, remediate and validate. The listing's claim for this loop is that it works toward "ensuring APIs meet enterprise security standards before deployment."

A team that uses Claude Code, has OpenAPI specs, wants OWASP-aligned detection paired with fixes, and wants the checks to happen before deployment matches the listing's description on all four points.